**Why do our two Go streaming handlers read text so differently?**

*I inherited a service with one endpoint full of nested `switch` statements and another that just prints a field. Is one of them out of date?*

Both follow the Claude API Go SDK's documented patterns. The loop for plain `client.Messages.NewStreaming` type-switches down to `anthropic.TextDelta`:

```go
switch eventVariant := event.AsAny().(type) {
case anthropic.ContentBlockDeltaEvent:
    switch deltaVariant := eventVariant.Delta.AsAny().(type) {
    case anthropic.TextDelta:
        fmt.Print(deltaVariant.Text)
    }
}
```

The loop for the beta streaming tool runner (`client.Beta.Messages.NewToolRunnerStreaming`) has no type switch:

```go
fmt.Print(event.Delta.Text)
```

That one-liner works because the field is empty for any event that isn't a text delta, so those events print nothing. The difference reflects which streaming style each endpoint uses.